A developer at a bike-share company relies on a tiny date-formatting package whose maintainer has disappeared. His app calls only two of its functions, and he is unsure whether to keep trusting it.

Anthropic's "Zero Trust for AI Agents" guide recommends AI vendoring for this case: having a frontier model reimplement the subset of functionality that a project actually uses. The advice is limited to dependencies that are small, are not actively maintained, and score poorly on OpenSSF Scorecard, a tool that rates dependencies on signals like signed releases and maintainer activity. For those, the guide says reimplementation is often safer than continuing to depend on them.

If his package meets all three conditions, he would have a model rewrite just the functionality he calls. The guide says to treat this "as a standard response to an unhealthy dependency, not an exotic workaround."